**I updated Claude Desktop on my Mac and now Code sessions keep asking before shell commands, even though they run in the sandbox. One of my routines got stuck waiting, too. Did I break something?**

Nothing is broken. Claude Desktop v5.11492.5 (2026-11-13) changed sandboxed shell commands in Code sessions on macOS and Linux. After that release, most of them asked first in the Manual and Accept edits permission modes, Auto mode checked many of them, and a routine could stop at a prompt, which matches what happened to yours.

To undo the change, set `autoAllowBashIfSandboxed` to `true` inside the `sandbox` block of `~/.claude/settings.json`, creating it if it doesn't exist:

```json
{
  "sandbox": {
    "autoAllowBashIfSandboxed": true
  }
}
```